**How a client tool call shows up in a response**

Your code needs to know which tool Claude wants run and with what arguments. For client tools declared in the Claude API's `tools` parameter, that information can arrive in the response as a block holding an identifier, the tool's name, and an input object. For instance, a stock lookup for the ticker `^GSPC` could come back as:

```json
[
  {
    "type": "tool_use",
    "id": "toolu_01D7FLrfh4GYq7yT1ULFeyMV",
    "name": "get_stock_price",
    "input": { "ticker": "^GSPC" }
  }
]
```

The `type` field names this kind of block: `tool_use`. Server tools differ, since each follows its own behavior.